The updated computer use tool, released when computer use became generally available on the Claude Platform, lets Claude take several actions per turn instead of one per model call. Computer use is the capability in which an agent looks at a screenshot and clicks, types, and scrolls to operate software. Anthropic says that with several actions per turn, tasks finish in fewer calls and less time.